# Which submission type fits your integration: a decision guide for Claude's Connectors Directory

A connector submission to Claude's Connectors Directory is an MCP server. The route depends on where that server runs and what you are distributing.

**Your server is hosted on the internet.** This is a remote MCP server, one that provides tools and data to Claude from an internet host. Submit it through the developer portal at claude.ai/directory/manage as an **MCP connector**. It has to be reachable over HTTPS, because the portal asks for an `https://` URL.

**Your remote server surfaces interactive UI.** This is an MCP App. It goes through the same portal as a remote server, with one addition: the submission must include carousel screenshots for the directory listing.

**Your server is local.** A local MCP server can't be submitted on its own. Desktop extension listings in the directory are deprecated, and local servers packaged as MCP Bundles (MCPB) are no longer accepted. To reach users through the directory, include the local server in a plugin, which is a separate kind of submission.

**You have skills to distribute.** The directory has no standalone submission type for skills. Bundle them in a plugin and submit the plugin.

| What you have | How it reaches the directory |
|---|---|
| Remote MCP server with an `https://` URL | Portal, **MCP connector** |
| MCP App | Portal, as a remote server, plus carousel screenshots |
| Local MCP server | Included in a plugin |
| Local server packaged as MCPB | No longer accepted; include the server in a plugin |
| Skills | Bundled in a plugin |